A developer at a laundry-pickup service is about to cut token spend on a Claude-powered scheduling bot. Reading the test runner, she spots a loop that re-sends any failed case, and the results file has just one row per case.

The `/claude-api hillclimb` flow, which iterates on an app against a fixed eval, asks two questions about such a runner before any tuning:

1. Which attempt's grade, transcript and usage land in the results?
2. Do the retry attempts show up in cost accounting?

Retries have to be visible in the cost figures and must not be silently absorbed. If her single row keeps only the final attempt's `usage`, the tokens of earlier attempts are missing from the total. The flow also scores strictly per attempt, so a pass reached only on retry is a fail unless she decides otherwise.